**Q: What retrieval scores did contextual embeddings get by themselves, with no keyword search or reranking?**

The Claude Cookbook contextual retrieval guide (September 13, 2024) tested them on 248 queries over a knowledge base of 9 codebases. Contextual embeddings add a generated context to each chunk before embedding it. The metric was Pass@k, which checks whether the correct ("golden") document appears in the first k results retrieved for a query. Contextual embeddings alone scored:

- Pass@5: 88.12%
- Pass@10: 92.34%
- Pass@20: 94.29%

Compared with the basic retrieval baseline, Pass@10 rose from about 87% to 92%. These scores come from that codebase dataset.